**Q: I'd expect the biggest discount to go to a big spender who left angry. Is that what the review-reputation skill recommends?**

It recommends leading with no offer at all. The review-reputation skill in Anthropic's Small Business plugin lists what usually works to win back each segment of lapsed customers. For a high-value customer who left a bad review, that is a personal call with no offer up front, because "the apology is the offer." A high-value customer with no complaint gets a note from the owner naming the last job. A mid-value customer of a seasonal business gets a timely reminder, with no discount needed. Only the low-value, one-time buyer is matched with a single low-cost offer, after which the business stops.